A new contributor needs one row from a huge lookup table and is about to search the whole text file for it. The fraud-detection skill in Anthropic's anthropics/healthcare repository has two read paths to its reference data, and the right one depends on who is reading.

Detectors (the deterministic claims checks), `source-row.js` and anything that gets cited read DuckDB through `query()` in `duck.js`. That lookup is exact and indexed, and it returns one row rather than running a 50 MB grep. A row that will be cited belongs on this path.

The skill's Discovery and Synthesize agents have a choice. They may grep the raw files, or they may run:

```
duckdb … -c "DESCRIBE t; SELECT * LIMIT 5"
```

The DuckDB command gives the same discoverability with far fewer tokens.